A property-management firm sells its lease-summary tool to two customers. One buys Claude through Amazon Bedrock, the other through Microsoft Foundry hosted on Azure. The tool tells the model how many tokens to reason with, and the developer planned to use Claude Opus 4.5 for both.

That plan needs a different model. The setting is extended thinking (`thinking.type: "enabled"` with `budget_tokens`), and through the Messages API on these two platforms it is available on Claude Haiku 4.5 only. Here Amazon Bedrock means the offering of that name, which is separate from Amazon Bedrock (bedrock-runtime); the bedrock-runtime offering supports more models, Claude Opus 4.5 among them.

To keep a thinking budget for both customers, the developer selects Claude Haiku 4.5 and sends `{"type": "enabled", "budget_tokens": 10000}` as `thinking`, with `max_tokens` set higher than the budget.